**Q: If I count rejected tool calls in Claude Code's telemetry, will I see every blocked call? I added a `Read` deny rule and hardly any rejections show up.**

You won't see all of them. Claude Code logs the OpenTelemetry event `claude_code.tool_decision` when a tool permission decision is made. It has a `tool_name` such as "Read", "Edit", "Write" or "NotebookEdit", and a `decision` of either `"accept"` or `"reject"`.

Your case is the exception. Most Read, Write and Edit calls that a `Read` or `Edit` deny rule refuses don't send the event. Claude Code still refuses those calls, so a low count doesn't show that the rule is failing. It does mean that counting `"reject"` events understates how many calls those deny rules stopped.